The review-issue command in anthropics/claude-cookbooks opens its work with a single GitHub CLI call that fetches the issue's details, comments included:

```bash
gh issue view $ARGUMENTS --repo anthropics/claude-cookbooks --json number,title,body,author,labels,state,comments,createdAt
```

Here `$ARGUMENTS` stands for the issue number passed to the command. The `--repo` flag names the repository, and `--json` requests eight fields: number, title, body, author, labels, state, comments and createdAt. This call is Step 1, "Gather issue context".